Below the chat input in Claude's official interface sit conversation starter buttons. A person decides whether and when to press one, and doing so kicks off an interaction that was defined in advance. That combination of user control and a predefined workflow matches one of the three core Model Context Protocol (MCP) primitives, so the buttons serve as an example of prompts.